**Q: Our contracts are confidential. If I run the amendment-history skill from Anthropic's claude-for-legal repository on them, how is the resulting write-up supposed to be handled?**

The amendment-history skill in the commercial-legal plugin treats its output as inheriting the privilege and confidentiality status of the base agreement and amendments it reads. Those documents are often privileged or confidential in their own right and are typically used for privileged analysis. The skill gives Claude four handling instructions. It prepends the work-product header from `## Outputs` in `~/.claude/plugins/config/claude-for-legal/commercial-legal/CLAUDE.md` to every output. The output is distributed only within the privilege circle, and it is stored where privileged materials live. Before any external delivery, the header is stripped.